**Q: What does a test case for a Claude Agent Skill look like when written down?**

One data-driven form is a JSON object with four fields. This example evaluates a PDF Skill:

```json
{
  "skills": ["pdf-processing"],
  "query": "Extract all text from this PDF file and save it to output.txt",
  "files": ["test-files/document.pdf"],
  "expected_behavior": [
    "Successfully reads the PDF file using an appropriate PDF processing library or command-line tool",
    "Extracts text content from all pages in the document without missing any pages",
    "Saves the extracted text to a file named output.txt in a clear, readable format"
  ]
}
```

`skills` names the Skill, `query` holds the request, and `files` lists the test input. `expected_behavior` acts as a simple testing rubric: a list of behaviors to check the result against. No built-in way to run such evaluations currently exists, so you can create your own system for them.